**Checklist: before submitting a Claude plugin to Anthropic's directory**

A plugin is a folder of skills, commands, agents, and MCP connectors that people add to Claude together. When you submit one, the developer portal validates its manifest, README, license, and scripts. Work through these items first.

- **The manifest is at `.claude-plugin/plugin.json`.** It has the fields that every Claude surface and the directory read: `name`, `displayName`, `version`, `description`, `author`, and `license`. For example:

```json
{
  "name": "expense-reports",
  "displayName": "Expense Reports",
  "version": "1.0.0",
  "description": "File, track, and approve expense reports from a conversation, using your finance system's connector and your company's approval rules.",
  "author": { "name": "Example Corp", "url": "https://example.com" },
  "license": "MIT"
}
```

- **The `version` has gone up since the last release.** It is the release number that people see, and it should rise every time you release.
- **The `description` makes sense to a newcomer.** People read it before they install the plugin.
- **A license is present.** The directory requires one, and it accepts either the `license` field or a `LICENSE` file.
- **The README has at least 40 words.** The directory requires this as well.
- **The files parse.** With Claude Code installed, go to the directory that contains the plugin folder and run `claude plugin validate ./expense-reports`. The output `✔ Validation passed` means that the manifest and any component files parse. Otherwise the command names the field that needs fixing.